**Q: Zoom webhooks arriving out of order. How do I keep a late event from reopening a finished meeting?**

The Zoom plugin's reference "Distributed Meeting Creation and Event Processing with Fallbacks" (in anthropics/knowledge-work-plugins) recommends two measures. First, persist `last_seen_event_ts` along with the meeting's status transitions, which the reference prescribes for handling out-of-order events. Second, add monotonic transition guards, which are checks that let a meeting's status move forward but not backward. The reference's own example covers exactly this case: do not move `ended -> in_progress`. With that guard in place, a meeting already recorded as `ended` stays `ended` even if an older event indicating `in_progress` is processed afterward.